**`claude-code-remote` under managed MCP control**

`claude-code-remote` is an MCP server that can still load when an administrator has deployed `managed-mcp.json`, the file that puts Claude Code's MCP servers under exclusive control. The exception holds on a self-hosted runner with Claude Code v2.1.301 or later. In that case the server loads with only its repository tools, not with its full set of tools.